**`OTEL_TRACES_EXPORT_INTERVAL`**

`OTEL_TRACES_EXPORT_INTERVAL` sets the interval at which Claude Code exports a batch of OpenTelemetry spans. The value is in milliseconds, and the default is 5000, which is five seconds. The variable belongs to Claude Code's distributed tracing, a beta feature that is off until it is enabled. This example shortens the interval to one second:

```bash
export OTEL_TRACES_EXPORT_INTERVAL=1000
```